**The closing explanation in a syntax-error repair**

Once told that its replacement was applied, `claude-opus-5-6` wraps up a sample `primes.py` repair in prose. It names the `get_primes` function and line 19, shows the loop header before and after the colon was added, and explains that Python requires a colon at the end of statements that start a code block. All of this fills a single `text` block, and no additional tool call is requested. Earlier replies in that text editor tool exchange stopped with `tool_use`, while this Messages API response has `stop_reason: "end_turn"`.